A graduate student named Tomás clones his lab's Python agent project onto a new laptop. The first run stops because Python cannot import `claude_agent_sdk`, the module of the Claude Agent SDK.

The troubleshooting notes in the README of the Agent SDK Development Plugin (agent-sdk-dev), which helps create and verify Claude Agent SDK applications, list three steps for this failure. Tomás should make sure the project's dependencies are installed, activate his virtual environment if the project uses one, and check that the SDK itself is present. The two commands are:

```bash
pip install -r requirements.txt
pip show claude-agent-sdk
```

The first installs the dependencies listed in `requirements.txt`, and the second confirms whether the SDK is installed. The virtual environment step applies only if he is using one.